**Q: My dispatcher spends the end of every day texting tomorrow's customers about who's coming and when. Can the Zapier for Home Services plugin for Claude take that over?**

That task matches the plugin's `appointment-reminders` component. According to the Claude marketplace listing for Zapier for Home Services, `appointment-reminders` texts customers a reminder before their visit, and the reminder includes the arrival window and the technician. The details come through Zapier from the business's schedule in Jobber, Housecall Pro, ServiceTitan, ServiceM8 or Workiz. The reminders can be sent once or set to go out every evening, and the every-evening option fits the end-of-day routine described here.